**Q: Which part of the Sana from Workday plugin handles general HR questions, and does Claude need to do anything before it calls Workday?**

General questions go to the skill named `workday`. In the Claude marketplace listing for Sana from Workday, it is described as a Workday HR assistant for any question about the user's employer, workforce, or HR. There is a preparatory step. The skill's description tells Claude to read the live `workday-agent-routing` skill before making the first Workday call. `workday-agent-routing` is not among the five skills listed as included in the plugin; the `workday` description refers to it as a live skill to read.